**User-writable npm prefix for Claude Code on Linux**

A user-writable npm prefix, `~/.npm-global`, is the fix that Anthropic's `claude-code-monitoring-guide` troubleshooting guide gives when `npm install -g` fails with permission errors on Linux. The steps save a list of existing global packages, create the directory, point npm at it, add its `bin` folder to PATH and install Claude Code. Users of zsh edit `~/.zshrc` in place of `~/.bashrc`.

```bash
npm list -g --depth=0 > ~/npm-global-packages.txt
mkdir -p ~/.npm-global
npm config set prefix ~/.npm-global
echo 'export PATH=~/.npm-global/bin:$PATH' >> ~/.bashrc
source ~/.bashrc
npm install -g @anthropic-ai/claude-code
```